Last spring Dmitri saved Claude's summary of a journal's AI policy, complete with quotes. Now he is submitting to the same journal again and plans to reuse that note without opening the policy.

The Claude Academy course AI Fluency for Scientists (beta) advises against both shortcuts. After Claude summarizes a journal's AI policy, the scientist should open the policy and find each quote in it. Claude's answers tell you where to look; the policy itself is the authority.

The age of the note is the second problem. These rules change often, so the course says to read the policy again each time you submit. For Dmitri that means pulling up the current policy, locating the quoted passages, and seeing what it says now.